**I just opened Claude Code and there's gray text in the input box about files I was editing recently. How does it know, and what is it?**

That's a prompt suggestion. At the start of a session, Claude Code puts a grayed-out example command in the prompt input to help you begin. It chooses the example from your project's git history, which is why it reflects recently worked-on files.

Later, after Claude responds, Claude Code can suggest a next prompt drawn from the conversation history, like the following step of a multi-part request. It skips suggestions in some situations, including plan mode, and they're off by default in sessions that don't fetch feature flags, such as on third-party providers.